**Q: I'm cleaning up the links in our team wiki and grouping them by domain. All the Claude learning resources live on platform.claude.com, correct?**

Three of the five do, and two are hosted elsewhere. The Quickstarts, which are deployable applications built with the Claude API, are on GitHub in the anthropics/claude-quickstarts repository (https://github.com/anthropics/claude-quickstarts). The Courses, which are step-by-step lessons on building with Claude, are on academy.claude.com (https://academy.claude.com/courses). The remaining three belong under platform.claude.com: the Claude Cookbook (https://platform.claude.com/cookbook), the use case guides (https://platform.claude.com/docs/en/about-claude/use-case-guides/overview) and the Glossary (https://platform.claude.com/docs/en/about-claude/glossary). Your wiki needs three domain groups: github.com, academy.claude.com and platform.claude.com.